**Uploads and removals after an uncertain failure (Plugins API)**

Uploads in the Claude Enterprise Plugins API, meaning `POST /v1/organizations/plugins` for a new plugin and `POST /v1/organizations/plugins/{plugin_id}/versions` for a new version, might be stored even when the call ends in `500`, `503`, or a lost response. Do not simply resend one. Removals behave differently. If a first attempt to delete a plugin or remove an installation setting went through, the repeat returns `404`, which counts as success provided the IDs in the request are correct.